By the time a creator sits down to write a prompt, the important decisions are already behind them. That idea defines where one Claude Academy course does its work: on the thinking that comes before any prompt, including whether AI should be used at all and how. The course describes this position as "upstream of prompting," and its title is "AI Fluency for Creative Work."